After shipping Claude login, the team behind a product-description generator for online shops adds a second control so that merchants can connect their Claude organization for billing. One engineer assumes that the branding rules they read for login carry over. The second control has its own reference. It is the Linked billing button of Claude Platform OAuth, labeled "Link your Claude organization", and permitted use of the Claude name and logo on it comes from the Linked Billing Beta Terms: https://www.anthropic.com/legal/linked-billing-terms.

The document the team read earlier, the Linked Identity Terms, is the one for the sign-in button. The shared design of the two buttons does not make the terms the same. Claude Platform OAuth is prerelease Beta Service software, so it can change during the beta and might not be suitable for production use.